**Who knows whether an MCP consent succeeded**

Whether a person's consent at a link actually worked is known to the MCP server alone. In a Claude Managed Agents session on Amazon Bedrock (beta), that server is free to repeat its request after it has been answered, and the repeat arrives as a new `agent.mcp_elicitation` event. An application reading the session's events therefore cannot treat a `user.mcp_elicitation_response` of type `accept` as evidence that consent was granted.